Gardeners type in a plot size, and an app built on the Claude API replies with how much compost to buy. The developer compares replies with stored answers character by character, and the failure list fills with quantities that are right.

Exact-match and substring graders in an eval often reject correct answers over surface differences. The ones to look for are these:

- casing, such as `Litres` against `litres`
- extra or trailing whitespace
- `4` versus `4.0`
- units included or omitted
- thousands separators, such as `1,200` against `1200`
- markdown fences around the value
- a sentence wrapped around the answer, such as "You will need 4 bags."

None of these makes the quantity wrong. The developer either normalises both sides of the comparison, the model's output and the expected value, or accepts a small set of equivalent forms for each case.